A developer is building an assistant for a small company's leadership, and she wants one shortcut that staff can use whenever someone proposes spending money. The chief of staff agent example in the Claude Agent SDK recipes of the anthropics/claude-cookbooks repository has such a shortcut. It is a custom slash command called `budget-impact`, a saved prompt kept as a Markdown file at `claude_agent_sdk/chief_of_staff_agent/.claude/commands/budget-impact.md`.

The file opens with front matter, the block between two `---` lines, which holds the command's name and a one-line statement of what it does:

```
---
name: budget-impact
description: Analyze the financial impact of a decision on budget, burn rate, and runway
---
```

The description names the three things the command covers: budget, burn rate and runway. Below the front matter comes the prompt text that Claude follows.